**Chrome and Microsoft Edge 137 or earlier with Claude for Outlook**

Chrome or Microsoft Edge at version 137 or earlier can limit Claude for Outlook in Outlook on the web. On those versions, Claude may be unable to search your mailbox, read attachments, or change a draft you have open. Update the browser to its latest version and restart it. People who cannot update the browser themselves should ask their IT administrator.